`check_guardrails` is held in `changes.py`, a module of the `merchant_agent` package in Anthropic's anthropics/commerce-agents repository. The merchant agent, which staff use to run the back office, stages every write until a person approves it, and `check_guardrails` runs at two points in that flow: once when a change is staged and again when the change is applied. The same module also holds `ChangeLedger`, which is in-memory.